**Q: A colleague told me that Anthropic's Marketing plugin can lay out a launch campaign week by week if I give it a goal and a budget. Is that true?**

Yes. The `/campaign-plan` command generates a full campaign brief with objectives, channels, a content calendar and success metrics. In the example from the plugin's README, the user gives a goal, an audience, a timeline and a budget range:

```
> /campaign-plan
Goal: Drive 500 signups for our new product launch
Audience: Technical decision-makers at enterprise companies
Timeline: 6 weeks
Budget range: $20,000-$30,000
```

The README says the resulting brief covers objectives, audience segmentation, key messages, channel strategy, a week-by-week content calendar and KPIs to track.